`GOOGLE_APPLICATION_CREDENTIALS` is an environment variable of Google's Application Default Credentials (ADC). Setting it to the path of a service account key file lets the SDK client for Claude Models on Google Cloud (Anthropic managed) authenticate with that key. The client defines no credential environment variable of its own, so this ADC variable is the one to use. Workload Identity Federation and service account impersonation also work, configured as they would be for any Google Cloud API.